A tournament-bracket scheduler for amateur tennis leagues has a small home-made function that guesses how many tokens of reasoning each schedule deserves: few for eight players, many for two hundred. The developer is now pointing the scheduler at Claude Fable 5.1.

That function was built for extended thinking, the manual `budget_tokens` mode found on earlier Claude models. Claude Fable 5.1 has a single thinking mode, adaptive thinking, and it is always on. With adaptive thinking the model decides how much to think, and the developer steers the depth with the `effort` parameter.

The token-guessing logic can go. In its place the scheduler picks an effort level per job, or leaves `effort` unset and gets Claude Fable 5.1's default of `high` on the Claude API. Because thinking is always on for this model, `effort` is the control even for the eight-player brackets.